**My code only ever appends to `messages`, and I never touch the system prompt or tools. So preserved thinking on Claude Fable 5.2 can't break for me, right?**

It still can, because changes you didn't write yourself count too. Preserved thinking is the Claude API's requirement that a replayed `thinking` block match the system prompt, tool set and earlier messages that produced it. Three indirect routes are worth inspecting. The bytes behind a URL in an earlier turn can change. An MCP tool list that isn't pinned can differ between requests. A proxy can alter the request on its way out. Each of these is an edit to what was already sent, just as rewriting an earlier turn is, and an edit invalidates the thinking blocks that come after it.